**Q: Our marketing team is protective of the company logo. If we submit our app to an Anthropic directory, what is Anthropic allowed to do with our branding?**

Submission gives Anthropic a non-exclusive, royalty-free, worldwide license to display your branding. Under the Anthropic Software Directory Terms, that means your name, trademarks, logos, and other branding materials associated with the app. The display takes place in Directories, which the terms define as any Anthropic directory, repository, surface, or similar offering. Its purpose is to identify and promote three things to Anthropic's users and the public: your app, Anthropic's Directories, and the Anthropic Services. Your marketing team should note that the promotion is therefore not limited to your own product.